**Field notes: channel membership in the Zoom Team Chat API, sorted by HTTP method**

Membership endpoints in the Zoom plugin's Team Chat reference follow a steady pattern: GET lists, POST adds, DELETE takes away. Paths that begin `/chat/channels/` below belong to the Chat Channels tag, and those that begin `/chat/users/` belong to the account-level tag.

**GET lists**
- `/chat/channels/{channelId}/members` lists members (`listUserLevelChannelMembers`).
- `/chat/channels/{channelId}/members/groups` lists group members.
- `/chat/users/{userId}/channels/{channelId}/members` lists members (`listChannelMembers`).
- `/chat/users/{userId}/channels/{channelId}/admins` lists administrators (`listChannelAdministrators`).

**POST adds**
- `/chat/channels/{channelId}/members/me` joins a channel (`joinChannel`).
- `/chat/channels/{channelId}/members` invites members (`InviteUserLevelChannelMembers`).
- `/chat/channels/{channelId}/members/groups` invites groups.
- `/chat/users/{userId}/channels/{channelId}/members` invites members (`inviteChannelMembers`).
- `/chat/users/{userId}/channels/{channelId}/admins` promotes channel members to administrators (`promoteChannelMembersAsAdmin`).

**DELETE takes away**
- `/chat/channels/{channelId}/members/me` leaves a channel (`leaveChannel`).
- `/chat/channels/{channelId}/members` batch removes members (`batchRemoveChannelMembers`).
- `/chat/channels/{channelId}/members/{identifier}` removes one member.
- `/chat/channels/{channelId}/members/groups/{groupId}` removes a group.
- `/chat/users/{userId}/channels/{channelId}/members` batch removes members (`batchRemoveUserChannelMembers`).
- `/chat/users/{userId}/channels/{channelId}/members/{identifier}` removes a single member (`removeAChannelMember`).
- `/chat/users/{userId}/channels/{channelId}/admins` batch demotes administrators (`batchDemoteChannelAdministrators`).

With DELETE, the end of the path decides the effect. A path that stops at `/members` is a batch removal, one that ends in `{identifier}` removes a single member, and one that ends in `me` leaves the channel. Capitalization of operation IDs is uneven: `InviteUserLevelChannelMembers` starts with a capital letter, while `inviteChannelMembers` does not.